**Finding out whether a gateway alters requests**

If you want to know whether an LLM gateway modifies what Claude Desktop on 3P sends, put an inbound request next to the matching upstream request. Differences in `cache_control` markers, the prompt caching breakpoints, don't count. Any other difference in the content of `messages`, `tools`, or `system` means the gateway doesn't meet the requirement to forward request content unchanged, which models with preserved thinking depend on because their thinking blocks are bound to earlier content.